**Metadata on MCP resource templates**

A resource template in the Model Context Protocol (MCP) is a parameterized URI for flexible queries. Templates can include metadata such as a title, a description and the expected MIME type, which makes them discoverable and self-documenting. This definition comes from a weather server:

```json
{
  "uriTemplate": "weather://forecast/{city}/{date}",
  "name": "weather-forecast",
  "title": "Weather Forecast",
  "description": "Get weather forecast for any city and date",
  "mimeType": "application/json"
}
```

With this template, users can get a forecast for any combination of city and date.